**Is the optional-parameter limit for Claude strict tools counted per tool?**

*Each of my strict tools on Claude Fable 5.2 has only six optional arguments. I'd understood the cap of 24 to be per tool, so I should be nowhere near it, right?*

The cap is per request, not per tool. On Claude Mythos Preview and models numbered 5.5 or lower, the Claude API adds up optional parameters over every strict tool schema (`strict: true`) and every JSON output schema in the request, and the total can be 24 at most. Any parameter missing from `required` counts as optional. With six apiece, four strict tools already bring you to 24, even though each tool looks simple when viewed alone.